**Custom tools that need approval: your client holds the call**

A custom tool in a Claude Managed Agents session with async tools (beta, header `managed-agents-2026-04-01`) is gated by you. When a call to such a tool needs approval, keep it on hold in your own client and let it go ahead only after you allow it. Holding it pauses that one call. The agent, which calls tools from scripts in these sessions, can keep working, and so can its other scripts and calls.